A developer building a plugin for a music-notation editor ran an agent against the plugin's GitHub repository last week. She assumed the conversation would vanish when the work ended, and now asks whether the record of that run still exists.

It does, unless she has deleted it. In Claude Managed Agents (beta, header `managed-agents-2026-04-01`), sessions are stateful resources, and their transcripts persist until you delete them. For that reason Managed Agents is not eligible for zero data retention (ZDR). One exception exists: self-hosted Managed Agents under Legacy ZDR.

This applies to sessions that mount a GitHub repository or use the GitHub MCP server, since both are Managed Agents capabilities. For the plugin developer, the practical step is simple. Finishing a task does not remove its transcript, so when she no longer wants the record of a run, she deletes it herself.